After a merger, a fleet-maintenance chatbot on Claude Sonnet 5.5 resumes old conversations under the new owner's unlinked account. The developer sets `prefix_mismatch_behavior` to `"error"`, hoping that any lost reasoning will raise a failure. Everything passes quietly.

That setting governs edits to earlier conversation. This case is routing between accounts, so the setting has no effect on it. Claude Sonnet 5.5's `thinking` blocks stay with the producing account or a linked one, and a block sent by another account is dropped while the request succeeds.

Without the preserved-thinking beta header the drop is silent. With the header, the Claude API and Google Cloud Vertex AI report it:

```
{"type": "thinking_dropped", "reason": "organization_binding_mismatch", "path": ...}
```

The developer should enable the header and alert on this `reason`, which points to the sending account and not to a history edit.